**What's the go/no-go test at the end of a self-hosted Claude Managed Agents upgrade, and what happens on each outcome?** *I'm the on-call person deciding.*

Start a session on the upgraded server and ask the agent to run a command.

**Go:** the command runs. Clients can send messages again, and you can finish whatever had to wait for the upgrade, such as replacing exposed secrets.

**No-go:** the new release doesn't start, or the command doesn't run. Troubleshoot the upgrade first, and roll back only if you can't fix the cause. Rolling back can be costly: the database migration can't be undone, so you might have to restore a backup, which loses everything written after it.

This test is the same for Kubernetes and Docker Compose deployments.